**Porting checklist: moving middleware code between Anthropic SDK languages**

Middleware (an interceptor that runs around each HTTP request an Anthropic SDK sends) follows one model across languages, but three details need checking when a service is rewritten.

**1. Middleware for a single request.** Outside C#, the SDK appends the extra middleware to whatever the client already has. The client's middleware ends up on the outside: a client-level logger wraps a timer that was added for one call. C# departs from this. There you set an entirely new list of handlers for the request, and the handlers execute in list order. When porting to C#, write out the complete list you want, in the order you want.

**2. The HTTP client and the beta Messages client.** Two names change with the language. One is the setting that replaces the HTTP client at client creation. The other is the beta Messages client, which matters because the built-in refusal-fallback middleware acts on requests sent through it. Once registered, that middleware resends a request that Claude declined to a fallback model.

| SDK | Replace the HTTP client with | Beta Messages client |
| --- | --- | --- |
| Python | `http_client` | `client.beta.messages` |
| TypeScript | `fetch` | `client.beta.messages` |
| C# | `HttpClient` | `client.Beta.Messages` |
| Go | `option.WithHTTPClient()` | `client.Beta.Messages` |
| Java | `ClientOptions.builder().httpClient()` | `client.beta().messages()` |
| PHP | `requestOptions: ['transporter' => $httpClient]` | `$client->beta->messages` |

**3. Ruby as the target.** Code that injects its own HTTP client has no direct translation, because Ruby is the one SDK where the HTTP client can't be replaced when the client is created. `Anthropic::Client.new` takes a `proxy` option, so check whether that covers what the original client was for.